Readers of a city council news digest should see the summary itself, not a sentence announcing it. The digest's developer had achieved this by starting Claude's reply with `Here is the requested summary:\n`, so that only the content followed.

This is a prefill, a partial assistant message on the last turn. Claude 4.6 and later models and Claude Mythos Preview return a 400 error for it on the Claude API. A direct instruction in the system prompt takes its place:

```text
Respond directly without preamble. Do not start with phrases like 'Here is...', 'Based on...', etc.
```

Three alternatives exist: directing Claude to put its output inside XML tags, using structured outputs (the feature that makes responses follow a given schema), or using tool calling. An occasional preamble may still slip through, and the digest's code can strip it in post-processing before publishing.